Noor records screencasts for a coding course and wants a quiet terminal: no rotating hints while Claude works, no playful words beside the spinner, no busy marker in the tab title. She has been cropping them out during editing.

In Claude Code she can switch them off in `/plugin`. Version 2.1.333 (November 30, 2026) turned four features into built-in plugins that can be turned off there: the terminal progress bar, `/radio`, spinner tips and the tab title's busy mark. In the same change the progress bar began following the tab's busy status. The spinner and turn-end words likewise became a built-in mod that can be turned off in `/plugin`. Noor opens `/plugin`, goes to the Built-in tab added in that release, and turns off the ones she does not want on camera.